**What an anonymous public call should return**

A `200 OK` status, a JSON-RPC tool result, and the absence of any `WWW-Authenticate` header together show that a public tool works without a token. That is the expected outcome on a lazy-authentication MCP server, one that asks Claude users to sign in only for protected tools. To check it before adding the server to Claude as a custom connector, a developer sends an unauthenticated `tools/call` from a terminal, substituting their own URL and tool name, using `curl` with `-i` so the status line is visible:

```bash
curl -si http://localhost:3000/mcp \
  -H 'Content-Type: application/json' \
  -H 'Accept: application/json, text/event-stream' \
  -d '{"jsonrpc":"2.0","id":1,"method":"tools/call","params":{"name":"list_products","arguments":{}}}'
```